A person who asks Claude in a Slack channel to read fourteen open threads and summarize them is not running that job on their own computer. The reading happens in the cloud, in a sandbox built for that thread, and the sandbox is ephemeral. The finished summary comes back to the thread, visible to the whole channel and available for others to use or extend. This is how Claude Tag executes work and delivers results.